**Merging `REVIEW.md` after an `/eval-builder` test**

`REVIEW.md` holds the rules that you test with `/eval-builder`, the public beta Claude Code command for evaluating `/code-review`. After a rule has been tested and you decide to keep it, merge the file into your default branch to make `/code-review` follow it. The merge has a second effect: the managed Code Review service, which comments on your pull requests on GitHub, reads this same file, so the reviews it produces can change too.